A backend developer has seen the big picture of a slow deploy and can tell that one stretch dominates. Now she needs the individual steps inside that stretch.

The time chart in Anthropic's claude-tag-oncall plugin answers with zooms, charts 2..N. They cover at least the start-up and the single longest interval, number at most four, and are otherwise one per problem.

Each zoom is one PNG with two panels on a shared x-axis. The top panel shows the lanes (the subject's layers, such as scheduler and worker) cropped to the range. Beneath is a waterfall of the steps inside the range, the form an APM trace viewer or a browser network panel uses. It has one row per step: a request, a query, a queue wait or a retry attempt. Rows are sorted by start time, show their duration, and are indented under the outer interval that brackets them.